The PlanetScale connector for Claude has four tools that deal with regions, cluster sizes and billing:

```
planetscale_list_regions_for_organization
planetscale_list_cluster_size_skus
planetscale_list_invoices
planetscale_get_invoice_line_items
```

In order, they list the regions for an organization, list cluster size SKUs, list invoices, and get an invoice's line items. These four are included in addition to the connector's tools for databases, branches, schema, queries, Insights data and documentation search.